# How to resolve a rate in a Claude for Manufacturing skill

The file `shared/secret-config.md` in Anthropic's Claude for Manufacturing plugin requires every skill that needs a commercial rate, such as labor or burden, to look for it in the following order and no other.

1. **Check the `MFG_*` environment variable.** Confirm by name that it is set, without printing it. If the plant profile also holds a value for the same rate, neither use nor print that value anywhere, including the internal cost sheet, whether as a comparison or as a conflict note. Mention only that it exists: *"labor rate from `MFG_LABOR_RATE`; the plant profile also holds one"*. The file's reason is that two numbers for one rate on the same sheet invite someone to pick the other.

2. **Look for a confirmed rate in the plant's rates file.** Run `plant_setup.py find`, take the `rates_path` it returns, and read the `## Plant rates` block there. An older profile keeps the rate in its own `### Commercial rates` section instead. Price on a confirmed rate with no label and cite it as *"plant profile, confirmed by <name> on <date>"*.

3. **Fall back to a placeholder in the same place.** A placeholder is an assumed value that has not been confirmed. Price on it and label it.

4. **If there is nothing, block the line.** Name the missing rate, say which lines it blocks, and give both ways to set it. For labor, the user can say *"update our labour rate"* to record it on the plant's rates page, or set `MFG_LABOR_RATE`. Ask for the rate once. On a yes it is saved to the rates page and never asked for again.